**`page` in List Project Tag Keys**

`page` is an optional string query parameter of List Project Tag Keys (`GET /v1/organizations/apps/project_tag_keys`), a Claude Admin API endpoint in beta for eligible Claude Enterprise organizations. It takes the cursor that the previous response returned in `next_page` and has a maximum length of 1024. A request that uses `page` must send the same `include_archived` value (the option that controls whether archived keys are listed) as the request that produced the cursor. If the values differ, the endpoint returns `400`.